**How to bring an Excel table or chart onto a Pitch Agent slide**

The Pitch Agent plugin in Anthropic's `anthropics/financial-services` GitHub repository has a pitch-deck skill whose formatting standards explain how Excel output should land in PowerPoint. They are general best practices, meant to be adapted to the template in use.

Charts and tables follow the same five steps:

1. Identify the dimensions of the target area.
2. Paste the chart or table.
3. Resize it immediately so that it fills the target area.
4. Verify that all text is still readable.
5. Adjust internal elements, such as legend position and axis labels, if needed.

A table carries four extra rules. Paste only the formatted table and leave out any source data or calculations. Enlarge it until it occupies its full section. Look at the column widths and adjust them so no text is truncated. Finally, check whether the formatting was preserved, because colors, borders and fonts may need adjustment after the paste.

The target size depends on the kind of visual. A chart should take up a substantial portion of its designated area, while a table should fill the width of its designated section completely. An image should be sized appropriately for its context and should never be thumbnail-sized.

Four indicators show that a visual is still too small, and all of them are to be avoided: the chart covers a small fraction of the available space, its text labels cannot be read, large empty areas surround it, or it looks like a "thumbnail".